Web fetching in the Claude Messages API can be narrowed in several ways. Domains are permitted with `allowed_domains` or refused with `blocked_domains`. Uses within one API request are capped by `max_uses`, which must be at least 1. The sources that contribute fetchable URLs are chosen with `url_sources`, and every source counts when it is left out. Citations stay off unless enabled through `citations`.

```json
{
  "type": "web_fetch_20250910",
  "name": "web_fetch",
  "citations": { "enabled": true }
}
```

These are options of `WebFetchTool20250910`.